A newspaper runs several installs of one MCP tunnel in Claude Enterprise for its archive-search server, and two certificate authorities (CAs) are already on the tunnel. An engineer switching one install's certificate setup asks whether the old install must go before the new one is built.

When changing the certificate option, the first install normally stays until its replacement, the second install, passes the setup page's tool call test. Removing it early, before setting up the second install, applies only when all three conditions hold:

* The second install needs a CA that isn't on the tunnel yet.
* Another install uses the tunnel's second CA.
* No other install, except added hosts, shares the first install's CA.

If any one of these is false, the engineer skips early removal and goes straight to setting up the second install.